The isolved People Cloud connector is an integration listed in the Claude marketplace under the tagline "Your isolved data, inside Claude." It gives employees self-service access to their own HR data held in isolved, from within Claude. That data includes time off balances, pay history, withholding and direct deposit splits. The capabilities available to a given employee vary with the organization's isolved configuration and enabled services.